Lex, an AI-powered writing platform, had a 20-30% reduction in monthly customer churn and a 50% decrease in cost after fully implementing Claude, according to Anthropic's case study. Founder Nathan Baschez identified the baseline for the cost figure: "A 50% reduction in cost from a competitive model we had previously used was helpful to the business!"